The error handler in a veterinary clinic's appointment-notes tool reads the `retry-after` header whenever the Claude API returns HTTP 429. One morning the header is missing, the handler falls back to longer and longer waits, and every attempt still fails.

This pattern fits an organization that has reached its tier's monthly spend cap, the most it can spend in a calendar month. While usage is paused for that reason, requests return 429 with error type `rate_limit_error`, the same type as for a rate limit, but the response has no `retry-after` header.

Backing off doesn't help. Retrying fails until access resumes, and that includes the SDK's automatic retries. Access returns at 00:00 UTC on the first day of the next month, or sooner if the organization moves to a higher tier. The handler should stop and alert someone.